If a Claude Code agent has no check to run, its own judgment is the only thing that declares the work complete. For that reason `/goal`, dynamic workflows, and runs that nobody is attending all depend on first giving Claude a check, like a build or a screenshot comparison, that it works against until it passes. That prerequisite is a verification loop.